**Environments and domain entries as fixes for an unreachable host**

An environment is what a Claude Tag channel's sessions run on, and its network access setting determines hosts Claude may reach. Giving a channel an environment that allows a host is the fix when Claude reports, in an Anthropic-hosted environment, that it can't reach that host. A domain entry is an alternative an admin can add, but it helps only with requests that go through Agent Proxy, the sandbox's network boundary. Pages opened with Claude's built-in fetch tool ignore domain entries.